`Activity` objects from the Activity Feed of Anthropic's Compliance API are identical whichever consumption pattern fetches them. Window polling queries periods bounded by `created_at.gte` and `created_at.lt`, while cursor-driven incremental reads pass a saved cursor from one response into the next request. Both work under the same constraints, among them a maximum `limit` of 5,000 per page, opaque cursors that must not be parsed and 600 requests per minute per parent organization. The only difference lies in the state that the client persists between calls.